Working with an AI assistant in the same tool, without jumping between tabs, is the aim of the embedded apps that Anthropic announced for Claude on November 10, 2026. Partners can now place their apps inside Claude itself. If the connector for a given tool supports the feature, that tool can sit beside the chat or go full screen, and Claude can be asked to make edits in it directly while sharing the screen with the user.